**Q: Quick sorting exercise for Claude in Microsoft Foundry with Hosted on Azure: prompts, flagged content, classifier scores, billing records. Which lives where?**

The dividing line is whether the data contains prompts or completions.

**On Azure infrastructure:** Anthropic processes prompts and completions there and stores retained content there. Retained content includes anything that Anthropic's safety systems flag for Anthropic to review.

**On Anthropic's systems, outside Azure:** operational data that holds no prompts or completions. Safety classifier scores, identifiers, and usage and billing data are examples.

From your list, prompts and flagged content fall on the Azure side, and classifier scores and billing records fall on the Anthropic side. The name Hosted on Azure refers to the infrastructure only. The service itself is still operated by Anthropic, and this split applies specifically to deployments that use that hosting option.